While building an internal dashboard, a front-end developer at a publishing house needs to label each kind of cap that a team's Claude API workspace can have. She wonders whether there is a fixed list of kinds. There is: in the Claude API's beta workspace rate limits endpoints, `BetaWorkspaceRateLimitType` is the rate limiter type, and it has nine possible values. Three of them are shown by name in its definition, followed by six more:

```
BetaWorkspaceRateLimitType = "fast_itpmca" or "fast_otpm" or "input_tokens_per_minute" or 6 more
```

Her dashboard therefore has to allow for nine values, not only `"fast_itpmca"`, `"fast_otpm"` and `"input_tokens_per_minute"`. The labels deserve care, because similar names count differently. `input_tokens_per_minute` counts every input token, cache reads included, while `input_tokens_per_minute_cache_aware` does not count cache reads.